The ActVox connector is one of the parts included in the ActVox plugin for Claude, a marketplace plugin for reading and updating a shared ActVox workspace. The plugin's listing gives the connector a single line of description: it connects to api.actvox.com. It ships alongside the plugin's skills, its slash commands and actvox-worker.